Even a round that fails to improve anything leaves traces in an eval hill-climb of a Claude app. The stored round number advances, the status table is refreshed, and the summary paragraph under that table is written anew. What stays put is the stored best, which moves only when a round's test score beats it. In `/claude-api hillclimb`, the round number and `best` live in `_state.json`; the table and the paragraph below it live in `narrative.md`.